A solo developer building a recipe-planning app wants a script that reads her Claude throughput ceilings. She looks for a way to make an administrative key in her individual Claude Console account and cannot create one.

The feature she wants is the Rate Limits API, which is part of the Claude Admin API, and an individual Console account can't create an Admin API key. The fix is to set up an organization first. She does that in the Claude Console on the Organization settings page, at `platform.claude.com/settings/organization`.

A developer whose company already has a Claude Console organization can use the Admin API with that organization. Organizations on the claude.ai Team plan are a different case: the Admin API isn't available to them, and that includes the Rate Limits API.